**Measuring end-to-end accuracy with an LLM judge**

Retrieval augmented generation (RAG) supplies Claude with passages from a knowledge base so that it can answer domain-specific questions. The Claude Cookbook RAG guide, published July 2, 2024, measures the end-to-end accuracy of such a system with an LLM judge, a second model that compares each generated answer with a reference "correct answer". In the recorded run, Claude 3 Haiku wrote the answers and Claude 3.5 Sonnet judged them.

Each verdict arrived as XML. A `<content>` block held an `<explanation>` of the reasoning and an `<is_correct>` value of `true` or `false`:

```xml
<content>
<explanation>The Generated Answer is correct. ...</explanation>
<is_correct>true</is_correct>
</content>
```

Claude 3.5 Sonnet graded on substance in that run. Different phrasing did not fail an answer, and neither did bullet-point formatting, extra detail that contradicted nothing, or the absence of a merely supplementary point. Leaving out a critical piece of the reference answer did fail it, even when everything else was accurate. One answer correctly contrasted `tool_use` deltas with text deltas in streaming, yet it was marked `false` because it never mentioned the delays between `tool_use` streaming events.

The evaluation covered 100 questions at roughly 5 seconds each and printed a running score from time to time:

```
Processed 70/100 questions. Current Accuracy: 0.6429
```

That figure belongs to the pairing of Claude 3 Haiku as generator and Claude 3.5 Sonnet as judge. A re-run on current models should be expected to produce different absolute values.